**I'm writing a parser for Voyage AI's HTTP embeddings response. Are the vectors in a top-level `embeddings` field, like in the Python library?**

No, `result.embeddings` belongs to the `voyageai` Python client. Over HTTP, the Atlas Embedding and Reranking API puts the vectors inside a `data` array. A two-input `voyage-4` request returns this, with vectors shortened:

```json
{
  "object": "list",
  "data": [
    {
      "object": "embedding",
      "embedding": [-0.013131560757756233, 0.019828535616397858 /* ... */],
      "index": 0
    },
    {
      "object": "embedding",
      "embedding": [-0.0069352793507277966, 0.020878976210951805 /* ... */],
      "index": 1
    }
  ],
  "model": "voyage-4",
  "usage": {
    "total_tokens": 10
  }
}
```

The top level holds `object` (set to `"list"`), `data`, `model`, and `usage`. Every `data` entry has `object` set to `"embedding"`, a float array named `embedding`, and an `index`. Read token consumption from `usage.total_tokens`.